A workstation manager wrote a logoff script to trim the settings copy that Claude Desktop leaves on disk. He later tried a key in his MDM (device management) profile for the same purpose, and the stored copy did not change.

The key is `disableLocalConfigCache` (boolean, default `false`, since version 2.7032.0), labeled "Keep only your organization ID and restrictions on disk". When it is on, Claude Desktop keeps only the organization ID and restrictions between launches, and not the organization's name or anything it has allowed. An earlier copy is cut down at the next launch that reaches the Admin Console.

His attempt failed because only the Enterprise Admin Console can set this key. A value in an MDM profile, the local configuration file or a bootstrap server's response is ignored. He turns it on in the Admin Console, noting that the app's crash reporting does not start while it is on.